Inheriting an older automation project, Leila finds two different names in the codebase for the tool that hands work to a helper agent. Some files say one thing, newer commits say another, and she can't tell whether these are two tools or whether half of the code is dead.

They are one tool. In the TypeScript Agent SDK, the tool that runs a subagent (a helper agent given a delegated task) is named `Agent`. `Task` is its previous name, and it is still accepted as an alias when this tool is available to the session. The alias holds only under that condition.

Leila can write `Agent` in new code and read the older `Task` references as meaning the same tool. Its result is described by the `AgentOutput` type, exported from `@anthropic-ai/claude-agent-sdk/sdk-tools`.